**Sessions already work for me through the Python SDK. Before trying outcomes in Claude Managed Agents, must I change any header configuration?**

No changes are needed. Outcomes, where a `user.define_outcome` event gives a session a task and a rubric to iterate against, run under the Managed Agents beta header `managed-agents-2026-04-01`. The SDK sets that header automatically on all `client.beta.sessions.*` calls. That covers `client.beta.sessions.create(...)` for making the session and `client.beta.sessions.events.send(...)` for delivering the outcome. No outcome-specific header exists to add on top of it, so the client that runs your conversational sessions today can send `user.define_outcome` as it stands.